To break connector usage out per RBAC group, a Claude Enterprise organization sends `group_by[]=rbac_group_id` to the Get Connector Usage endpoint, `GET /v1/organizations/analytics/connectors`. The rows that come back carry a tagged group identifier beginning with `rbac_group_`, and its spelling matches what the spend-limits API uses. This value sits in the `rbac_group_id` field, which is absent from rows when the request did not use that grouping.